**Our Claude Tag block entries seem to do nothing in our self-hosted environment. What should I check first?**

Check how the environment's sessions send their traffic. Domain entries, the allow and block rules that you add to a Bundle with the Claude Tag API (beta, Claude Enterprise organizations only), apply only to requests that go through an Agent Proxy. In an environment that you host, they take effect only if its sessions route requests through one. If the sessions reach the network another way, the entries neither allow nor block those requests. The proxy can be one that you run yourself, and the Claude Code documentation covers this under Self-hosted Agent Proxy: https://code.claude.com/docs/en/self-hosted-agent-proxy.